Until now, Bastien has only chatted with Claude on his Max plan. He wants to build a wine-pairing helper for his restaurant's website and has never opened the developer side. His idea is to pick any throwaway setup today and tidy it up later.

To receive the monthly Claude API credits included with Max, Ultra, and Team plans, he needs a Claude Console organization. He can create one first at platform.claude.com, or create one during the claim flow on claude.ai.

A throwaway choice would be awkward to undo. Each plan links to one Console organization, and each organization can receive credits from one plan. Subscribers can't change the linked organization themselves, so a later change goes through support. Bastien should create the organization he intends to build the pairing helper in and link that one.